# True or false: a quiz on Claude Managed Agents setup

Each statement concerns Claude Managed Agents (beta) on the Claude API and `ant`, Anthropic's command-line tool. Decide before reading the answer.

**1. A build pipeline should authenticate the same way as a laptop.**
False. Installing `ant` and running `ant auth login` is recommended for local development. CI jobs, and servers with an identity provider, call for Workload Identity Federation.

**2. The first `ant auth login` always asks for an organization.**
False. The command opens your browser, and the organization prompt applies only to members of more than one organization. The workspace selection follows.

**3. Windows users can install `ant`.**
True. They can run `curl -fsSL https://platform.claude.com/install/ant.sh | sh` inside Windows Subsystem for Linux (WSL); the same script serves macOS and Linux. Anyone who signs in within WSL should also run code there, so that the code finds the sign-in.

**4. Any Go version can install the CLI from source.**
False. `go install github.com/anthropics/anthropic-cli/v2/cmd/ant@latest` requires Go 1.26.11 or later. The binary is written to `$(go env GOPATH)/bin`, and `export PATH="$PATH:$(go env GOPATH)/bin"` adds that directory if `PATH` lacks it.

**5. Only user turns count as events.**
False. Events are the messages passing between your application and the agent, and they include tool results and status updates alongside user turns.

**6. Fable and Mythos models can both power an agent.**
True. The supported Fable IDs are `claude-fable-5`, `claude-fable-5-1` and `claude-fable-5-2`. For Mythos they are `claude-mythos-preview`, `claude-mythos-5`, `claude-mythos-5-1` and `claude-mythos-5-2`.